Before merging two internal bots into one warehouse operations agent on Claude Opus 5.5, an engineer wants to know how much schema a single request can carry. The agent will use structured outputs, the Claude Platform feature that covers JSON output schemas and strict tool use (`strict: true`, which holds tool inputs to their schema).

For Claude Mythos Preview and models numbered 5.5 or lower, three complexity limits apply per request, alongside additional internal limits:

| Limit | Value |
| --- | --- |
| Tools with `strict: true` | 20 |
| Optional parameters | 24 |
| Parameters with union types | 16 |

Non-strict tools don't count toward the 20. An optional parameter is any parameter missing from `required`, totaled over all strict tool schemas and JSON output schemas. Union types are `anyOf` or type arrays. If the merged agent has 23 tools, at least three of them must stay non-strict.